**Q: Precedent deals in S&P Global's IB/M&A tear sheet: how are they searched, and where are they stored?**

The tear-sheet skill's IB/M&A reference, in S&P Global's plugin in anthropics/financial-services, tells Claude to search for comparable (precedent) transactions, data permitting, by the specific industry that the profile query returned. Its example is "cloud observability software M&A transactions" rather than "technology M&A". If the user specified comps, Claude also tries "[comp company] acquisition deal multiples." The results are appended to `/tmp/tear-sheet/ma-activity.csv`, the same file that holds the company's own acquisitions and divestitures. Each comparable transaction is marked `type=precedent` so that it can be told apart from the company's own deals.